The tool runner is an SDK abstraction for the Claude API, called in Python as `client.beta.messages.tool_runner()` in the beta namespace. It replaces the hand-written agentic loop and takes care of error wrapping, result formatting and conversation management internally. Each tool is a function; the `@beta_tool` decorator derives its input schema from the signature, and `.until_done()` returns the final message once the loop completes.

```python
import json

import anthropic
from anthropic import beta_tool

client = anthropic.Anthropic()


@beta_tool
def list_calendar_events(date: str) -> str:
    """List all calendar events on a given date.

    Args:
        date: Date in YYYY-MM-DD format.
    """
    return json.dumps(
        {"events": [{"title": "Existing meeting", "start": "14:00", "end": "15:00"}]}
    )


final_message = client.beta.messages.tool_runner(
    model="claude-opus-5-6",
    max_tokens=1024,
    tools=[list_calendar_events],
    messages=[{"role": "user", "content": "Check what I have on Monday, March 30, 2026."}],
).until_done()
```